**Is a Managed Agents session the same thing as a thread?**

*I've been treating "session" and "thread" as two words for one thing in Claude Managed Agents. A coworker says they're different. How do they actually relate?*

Your coworker is right. In Managed Agents, a beta feature of the Claude API, a thread is an execution thread that lives within a session. Every session has one primary thread, and it may also have child threads. The number of child threads can be zero, one or several.

A session with no child threads contains only its primary thread, which may be why the two terms seemed interchangeable. They still have separate IDs. To retrieve any single thread, call `GET /v1/sessions/{session_id}/threads/{thread_id}`, which takes the session's ID and the thread's ID.